**How can I confirm that EFS is really writing to my bucket?**

*Setup looks finished, but I'd like proof before pointing customers at it.*

Send a test request first and look for its file. Enterprise Frontier Safeguards (EFS), in beta on Claude Models on Google Cloud (Google managed), stores retained prompts and responses in your own Cloud Storage bucket. Within a few minutes of the test, a new file should show up under the `slab/` prefix. List it with the gcloud CLI, substituting your bucket's name:

```bash
gcloud storage ls --long --recursive gs://YOUR_BUCKET_US/slab/
```

Start real traffic only after you've seen that the test reached the bucket. If the request itself failed, read its error: `storage_bucket_required` and `storage_not_approved` each point to a different thing to check.